**Q: My agent checked a receipt with OnChainDiligence and got VALID back. So the payment settled and the service was delivered, yes?**

A VALID result does not establish that by itself. OnChainDiligence's Claude marketplace listing says that VALID "proves receipt integrity and authenticity under the verifier contract only." The result concerns the receipt, which is checked with `verify_receipt`, the read-only tool in the public OnChainDiligence MCP connector that verifies a receipt proof. The listing names four things that a VALID result does not by itself prove: safety, compliance, settlement and service delivery. Both of your conclusions, that the payment settled and that the service was delivered, are on that list.